PDF upload lets a user give Claude a PDF and have Claude summarize its content, according to the evaluation answers in the Claude Cookbook guide "Retrieval augmented generation" (July 2, 2024). The stated benefit is that long documents become easier to understand without reading everything. In the guide's recorded run, an answer from Claude 3 Haiku described this core function and added more steps and capabilities, and the Claude 3.5 Sonnet judge marked it correct.